**As an admin, can I see in telemetry which managed settings a Claude Code session ended up with?**

You can, on Claude Code v2.1.274 or later, by setting `OTEL_LOG_MANAGED_SETTINGS` to `1`. Claude Code then adds two things to its `managed_settings_resolved` OpenTelemetry log events: the managed settings in redacted form, and a SHA-256 digest computed from the settings before redaction.

The option is disabled by default. Where you set it matters: use the shell, user settings, or managed settings. A value placed in project or local settings doesn't turn it on.

```bash
export OTEL_LOG_MANAGED_SETTINGS="1"
claude
```